**Unapproved permissions requested: what it means**

**Unapproved permissions requested** is Slack's signal that the permissions the Claude app asks for have changed since the workspace approved it. Slack requires a fresh approval for the additions. Before approving, an admin working on Claude Tag can review exactly what is being granted, because the consent screen lists each permission being added. The approval applies only to the Claude app already installed in that workspace.